**Calling List Bundle Targets with curl**

List Bundle Targets, a beta Claude API endpoint, can be called from a shell to see the Slack channels and Slack workspaces a Claude Tag Bundle is attached to. `$BUNDLE_ID` holds the Bundle's identifier, and `$ANTHROPIC_API_KEY` holds the API key, which is sent as a Bearer token in the `Authorization` header.

```bash
curl https://api.anthropic.com/v1/organizations/claude_tag/bundles/$BUNDLE_ID/targets \
    -H 'anthropic-version: 2026-10-21' \
    -H 'anthropic-beta: experimental-claude-tag-2026-10-21' \
    -H "Authorization: Bearer $ANTHROPIC_API_KEY"
```